**Design note: SDK floor for an agent that uses memory and dreaming**

*Context.* Our PHP service runs on Claude Managed Agents through the Anthropic PHP SDK. It depends on memory, on dreaming and on previews of agent messages. This note records which release supplies each piece.

*Memory.* Managed Agents Memory entered public beta in 0.17.0 (2026-04-23). The `agent-memory-2026-07-22` beta header was added in 0.36.0, released on 2026-07-02. The date inside the header name is later than the date of that release.

*Dreaming.* Support for dreaming arrived in 0.37.0 (2026-07-16). A dream has an input memory store, and 0.42.0 (2026-08-13) added `output_behavior` to dream creation. That parameter selects one of two results: creating a new memory store, or updating the input store in place. We want to keep the input store for comparison, so we will choose a new store.

*Previews.* Version 0.37.0 also added a session delta accumulator, a helper for `agent.message` previews. Support for MCP Tunnels shipped in that same release, although this service does not use it yet.

*Other Managed Agents features already covered.* Multiagents, outcomes, webhooks and vault validation date from 0.20.0 (2026-05-06). Self-hosted sandboxes and their sandbox helpers date from 0.23.0 (2026-05-19). Deployments and environment variable credentials date from 0.29.0 (2026-06-09). None of these raises the floor.

*Decision.* Require 0.42.0 or later. Version 0.37.0 would cover dreaming and the accumulator, but it predates `output_behavior`, which is the newest item that the service needs.